**A dim transcript line naming your mod**

If a dim line with your mod's name appears in a Claude Code transcript, it is the report Claude Code writes for cases like a load-stopping code error, a skipped hook, or a refusal by another mod. The transcript is where that report goes when the session hot-reloads a plugin directory. Two setups qualify: you launched an interactive session with the `--plugin-dir` flag, or hot reloading is turned on for mods that Claude wrote.